**Q: In a Linear bridge for Claude Managed Agents, if Linear rejects my post for a reason no retry will fix, I figure I should log it and still return success to Anthropic's webhook. Is that sensible?**

It is, and the Linear bridge quickstart in anthropics/claude-quickstarts does exactly that. A Managed Agents webhook endpoint should return 2xx once it has either handled an event or decided to ignore it. Anything else triggers a retry, and ~20 consecutive failures auto-disables the endpoint. So the quickstart logs and acks, instead of throwing, the Linear errors a retry can't fix: no token for the org, a revoked install or a refused token refresh, and an agent session that Linear has closed.